A careful contracts attorney looks at a draft write-up for a department head and wants to add a fourth to-do item, plus a closing paragraph of extra context. The draft is already near its word limit.

The stakeholder-summary skill, found in the commercial-legal plugin of Anthropic's claude-for-legal repository, rules against both additions. Its action checklist holds at most three items, on the reasoning that "if you want a fourth, the first three aren't tight enough." The close is meant to be one line about approval timing. If it needs a third paragraph, the skill says to fold that content into the checklist and not let the close grow into a fourth block.

The whole summary stays under 200 words. Writing more, the skill argues, means including detail the stakeholder doesn't need, since they have the review memo for that.